**A flowchart in words for the Claude prompt cache duration**

Claude's prompt cache keeps a request prefix for 5 minutes by default or for 1 hour at a higher write price. A third route holds the 5-minute entry open with keep-alive requests, cheap repeats of the last call. Begin by counting the gaps between consecutive requests in a conversation. Check the model branches first, because a rule that names your model outranks a general one.

**Branch 1: Claude Fable 5.1 or Claude Fable 5.2.** Pauses of minutes point to keep-alive. Pauses stretching toward an hour, with few passing it, point to the 1-hour duration. On Fable 5.2, keep-alive cost about 4.5% to 19% less, both with 10% of turns paused and with 6 minutes before every turn. The 1-hour cache came out ahead only with 45 minutes before every turn, by about $0.12 USD across a session of 5 bug reports.

**Branch 2: Claude Opus 5.5 or Claude Sonnet 5.5.** Choose keep-alive when just 1 or 2 gaps in 20 land between 5 minutes and an hour and none runs beyond about half an hour. Savings at default effort were 8% to 13% on Opus 5.5 and 8% to 16% on Sonnet 5.5, measured with `max_tokens: 1` requests. If a pause precedes every turn and few exceed an hour, take the 1-hour duration.

**Branch 3: no model rule matched, or Claude Haiku 5.5.**
- Turns seconds apart: 5-minute default.
- About 1 gap in 20 or more between 5 minutes and an hour, few longer: 1-hour duration.
- About 60% or more of the pauses over 5 minutes also exceed an hour: 5-minute default.

Haiku 5.5 always lands here. A `max_tokens: 0` request did refresh its cache in a separate test, but its 0.1x read price makes each keep-alive twice as costly, relative to input price, as at the 0.05x of Opus 5.5 and Sonnet 5.5.